Cost determines where a check belongs in a migration: an expensive build is kept out of the translation loop, while a cheap typecheck can run inside it. A team whose target offers an inexpensive typecheck, for example `tsc` or `go vet`, should remove the rules that deny the compiler and let the typechecker run in the loop. This advice comes from the Claude Code Migration Kit, which phrases it as "every referee has a price, and the price decides its position."